To learn which configuration his agent will pick up in a repository, Lars wrote a script that reads several settings files and merges them by his own guess at the precedence. He doesn't trust its output.

The TypeScript Agent SDK has `resolveSettings(options?: ResolveSettingsOptions): Promise<ResolvedSettings>`. It resolves the effective Claude Code settings for a directory with the same merge engine as the CLI, without spawning the Claude CLI. Its purpose is to inspect the configuration that a `query()` call would see before invoking one.

```typescript
import { resolveSettings } from "@anthropic-ai/claude-agent-sdk";

const { effective } = await resolveSettings({ cwd: "/path/to/project" });
console.log(effective);
```

The function is alpha, and its API may change before stabilization. Its snapshot can also differ from what a live `query()` session applies: it doesn't execute the `policyHelper` subprocess, doesn't fetch server-managed settings, and returns `permissions.defaultMode` as-is from every tier.